**Q: The server address in my Zoom RTMS webhook looks like `rtms-sjc1.zoom.us`. What does "sjc" mean, and what other values could show up there?**

Those letters are an airport/region code, and `sjc` stands for San Jose, California. Zoom RTMS server URLs, delivered in the `server_urls` field of the start events, contain such a code. The RTMS webhooks reference in the Zoom plugin (part of Anthropic's knowledge-work-plugins repository) lists five:

| Code | Location |
|---|---|
| `sjc` | San Jose, California |
| `iad` | Washington DC |
| `sin` | Singapore |
| `fra` | Frankfurt, Germany |
| `syd` | Sydney, Australia |

The plugin's production tip is to route webhooks to workers in the same region as the Zoom server.